`client.beta.sessions.events.send` delivers events such as a `user.message` to a Claude Managed Agents (beta) session from the Python SDK. When following workflow runs (executions of multi-agent programs the agent writes), call it inside an event stream that is already open, then loop over the stream and match on `event.type`. Below, `client` is your SDK client and `session_id` identifies the session.

```python
with client.beta.sessions.events.stream(session_id) as stream:
    client.beta.sessions.events.send(
        session_id,
        events=[
            {
                "type": "user.message",
                "content": [{"type": "text", "text": "Which leases in /leases renew automatically?"}],
            },
        ],
    )
    for event in stream:
        match event.type:
            case "workflow_run.created":
                print(f"Run started: {event.name}")
            case "session.status_terminated":
                break
```